A publishing house with separate organizations for its textbook and fiction imprints checks one combined file of records, and every fiction row fails. The cause is how `axt-verify`, Anthropic's open-source verifier for the Access Transparency transparency log (beta), scopes a check. Each organization has its own log, and any event whose `organization_uuid` differs from the UUID given with `--org` fails with exit status `1`.

A parent organization therefore divides the export by organization before verifying, and passes each part with the matching UUID:

```bash
axt-verify --org <textbook organization UUID> events textbook-events
axt-verify --org <fiction organization UUID> events fiction-events
```

Take each child organization's UUID from the Claude Console, not from the Compliance API responses being verified.